# Decision guide: should the event loop break, and is the session over?

A client for Claude Managed Agents, Anthropic's hosted agent service, reads a stream of events from each session (one run of an agent). Two separate questions come up as events arrive: whether to leave the loop, and whether the session can still continue afterward.

| Event | Break the loop? | What it means |
|---|---|---|
| `session.status_terminated` | Yes | The session has terminated. |
| `session.status_idle`, `stop_reason` is `requires_action` | No | Keep reading and handle what the session needs from the client. |
| `session.status_idle`, `stop_reason` is `budget_reached` | Yes | Not terminal. A budget change or removal resumes the session, and nothing else does. |
| `session.status_idle`, any other `stop_reason` | Yes | Terminal. |
| `span.model_request_end` | No | Carries usage. Record it. |

The break rule is short: leave on termination, or on idle with any stop reason except `requires_action`. The `budget_reached` row deserves its own branch after the loop, because reporting that session as finished would be wrong. Someone has to decide whether to change the budget, remove it, or leave the session stopped.

Usage figures help with that decision. They arrive on `span.model_request_end` events, so a client that records them while looping already has the numbers when the budget stop comes.

After breaking, look for the agent's work product. Artifacts are written to `/mnt/session/outputs/`, and the client lists them by scoping a file listing to the session:

```
files.list({scope_id: session.id, ...})
```